Getting Google to issue identity tokens for a Cloud Run service involves no feature to enable, because tokens become available as soon as a service account is attached. The same holds for App Engine, Cloud Functions and Compute Engine (GCE) workloads using Workload Identity Federation (WIF) with the Claude API. To run `my-service` as a dedicated, user-managed identity, pass its address to `--service-account` when deploying:

```bash
gcloud run deploy my-service \
  --service-account inference-worker@my-project.iam.gserviceaccount.com
```